# Onboarding Dialogue: What Does an Inference Hooks Deny Actually Stop?

*A new engineer talks with a colleague about their AI security server, the HTTPS service that returns verdicts for Inference hooks, which only Claude Enterprise organizations can use.*

**New engineer:** We receive prompts, tool call frames and file frames. Do I need three response formats?

**Colleague:** One covers all of them. To permit, send HTTP 200 with `{"action": "allow"}`. To block, send HTTP 200 again:

```json
{
  "action": "deny",
  "deny_reason": "This prompt appears to contain customer payment card data, which your organization's policy does not allow.",
  "reference_id": "scan_01HXPT4R9V"
}
```

You could leave out everything but `action`.

**New engineer:** What happens when I deny a tool call frame?

**Colleague:** All of its tool calls stop, and the response ends with the error that a denied prompt gets, carrying your `deny_reason`. With an allow, the calls run and the response carries on.

**New engineer:** Does the earlier part of the answer vanish?

**Colleague:** No. Text delivered ahead of the first tool call isn't taken back.

**New engineer:** And a file frame, the one for an upload?

**Colleague:** An allow lets the file proceed. A deny refuses that upload, meaning Anthropic doesn't keep the file and doesn't pass that copy to Claude.

**New engineer:** So the contents are fully blocked, and the member is told why?

**Colleague:** Neither is guaranteed. If the app reads text itself and sends it along with the message, the file deny might not stop that text. And file frames are the exception for explanations: your `deny_reason` might never reach the member.